**`claudeCode.newLook`**

`claudeCode.newLook` is a setting for Claude Code in VS Code that lets a user try a new look for the panel. It was added in Claude Code 2.1.333, released on November 30, 2026. A change to the setting does not show at once, because it applies after a reload.